Five Zoom IQ read APIs show up under write scopes in Zoom's classic OAuth scope list. They are List scheduled meetings, List conversations, Get conversation content analysis, Get conversation interactions and Get conversation information. Per `classic-scopes.md`, the reference shipped with the Zoom plugin in the anthropics/knowledge-work-plugins repository, the scopes that pair these reads with the conversation write APIs are `iq_conversation:write` and the admin variant `iq_conversation:write:admin`.